**What does Research do in Claude? Should I just use it for everything?**

Keep it for the big questions. Research is an option in Claude's + menu that runs many searches and hands back a single brief with citations. All that searching takes minutes, which is the reason to reserve it for questions large enough to justify the wait. It is available on paid plans. Web search is a separate option from Research, and if you're unsure which suits a given question, you can ask Claude itself: "What does Research do, and when would I use it instead of web search?"